The operations lead at a bike-share company is halfway through connecting an AI agent to Slack and already wonders whether it could remember past chats or read the team's code. When will those options come up?

According to the CLAUDE.md of the Slack × Claude Managed Agents quickstart (anthropics/claude-quickstarts), they come up after the base bridge works. Only then is Claude told to offer extensions, and it asks the user which ones, if any, they want. There are six on the list:

- a GitHub repo mounted into the session container
- MCP tools, so the agent can act and not only reply
- outcomes, a rubric-graded iterate loop
- multiagent, a coordinator with a subagent roster
- a memory store for cross-session persistence
- custom tools executed on the host side

She can choose none of them and keep the plain mention-and-reply bridge.